**Can I make Claude Sonnet 5 think less often without disabling thinking altogether?** I still want it for tough queries.

**Answer:** Yes. Adaptive thinking is on by default on Claude Sonnet 5, and how readily it triggers can be steered through the prompt. Thinking blocks may show up more often than you want, which can happen with large or complex system prompts. Tell the model when thinking is worth it:

```text
Thinking adds latency and should only be used when it will meaningfully improve answer quality, typically for problems that require multistep reasoning. When in doubt, respond directly.
```

After adding this, measure its effect on performance, including on those tough queries, as you would for any prompt change.